**Can the fetch tool open any URL the agent makes up?**

*Will `web_fetch` load an address that nobody has mentioned in my Managed Agents session, as long as the domain is allowed?*

No. In Claude Managed Agents (beta), the `web_fetch` tool opens only URLs that have already appeared in the session. An allowed domain is not enough when the URL has not yet appeared.

This rule sits alongside the other limits on the tool, which runs on Anthropic's servers: its own domain list, your organization's web fetch settings in the Claude Console, and, in a `limited` cloud environment, the environment's allowed hosts.